**What has to be decided before enabling case re-runs?**

*About to add a flag that re-runs failed cases in my Claude app eval. Anything to settle first?*

Settle the case-retry semantics, meaning an explicit rule for which attempt ends up in the results. As soon as a case can have more than one attempt, three things need a defined origin: the grade, the transcript and the usage. Each case's transcript, `usage`, cost and grade should come from the same model call, so pick an attempt instead of mixing fields across attempts.

A default exists for the grade: score strictly per attempt, so a case that passed only on retry is a fail unless you decide otherwise. Cost is handled separately, and it includes every attempt no matter which one is shown.